The deployment run webhooks in Claude Managed Agents (beta) are `deployment_run.started`, `deployment_run.succeeded` and `deployment_run.failed`. Only scheduled runs of a deployment emit them; manual runs do not. The succeeded and failed events carry the same `data.id`, which is the run ID, as the `deployment_run.started` event for that run.